For a coordinator to hear that a swarm agent has gone idle, two conditions must hold in the multi-agent-swarm Claude Code plugin. The settings file `.claude/multi-agent-swarm.local.md` has to exist, and its frontmatter has to say `enabled: true`. A missing file causes an immediate `exit 0`, and the check `[[ "$ENABLED" != "true" ]]` likewise exits 0 without sending anything. The script that applies these checks and then delivers the idle notice is `hooks/agent-stop-notification.sh`.